**One tile lost its notes, the other didn't**

Samira, a consultant, switched from her personal Claude account to her firm's organization on her iPhone, then switched back. Her coffee tally was intact. The list she had typed into her nearby-trails tile, which uses her location, was gone.

Both are Home Screen widgets made with Claude for iOS, in beta on the Pro, Max, and Ultra plans, and they are treated differently when the account or organization changes. A widget loses what was entered in it if it uses a connected app or location, or if it gets its content from a scheduled task or a chat. Other widgets keep their entries until the user switches back.

The trails widget fell in the first group because of location. The tally used none of those things, so its count was waiting when Samira returned.